A community hospital has been invited to join a study run with two other centers, and its research administrator asks what the draft document will expect of each participating institution. The draft is being prepared with the clinical-trial-protocol skill, a Claude Code skill in Anthropic's anthropics/healthcare repository.

According to the skill's guidance for the Statement of Compliance, every engaged institution has two duties. First, it must have a current Federal-Wide Assurance (FWA) issued by the Office for Human Research Protections (OHRP). Second, it must provide the protocol, the associated informed consent documents and the recruitment materials for review and approval by an appropriate Institutional Review Board (IRB) or Ethics Committee (EC) that is registered with OHRP. The wording is "Each engaged institution", so it covers her hospital as well as the lead site. The skill's README says its output is not medical, legal or regulatory advice.